**Our repo's `.git/config` defines a custom filter driver. It used to run when Claude Code made worktrees, and I'm sure it's still meant to. What broke?**

The behavior changed. Before v2.1.247, Claude Code did run the repository's filter drivers during worktree creation. It now skips any filter driver defined in the repository's own git config, whether that's Git LFS or a custom one like yours. The reasoning is about trust: a filter driver is a shell command, and anything with write access to the repository, Claude included, could have placed one there. If the skipped driver is Git LFS, running `git lfs pull` in the worktree brings in the real files.